A helper-starting tool, offered to a Claude Opus 5.5 lead agent with no cap on how many same-model helpers it could launch, went mostly unused in Anthropic's September 24, 2026 Claude API runs. With no time-matters sentence or elapsed-time clock in the prompt, the lead started a helper in 5 of 300 attempts on DRACO research tasks, 13 of 1,479 on Humanity's Last Exam, and none of 280 on a physics set. Anthropic's team figures therefore mostly describe the lead working alone, under the team's own instructions and tools.